**Fields of `advisor_result`**

`advisor_result` carries two fields, `text` and `stop_reason`. It is one of three types that the `content` of an `advisor_tool_result` block can take in the Claude API's beta advisor tool, and it appears when the advisor model answers in plaintext, as Claude Opus 4.8 does. Advisors that encrypt, such as Claude Opus 5.6, never use it. A Python check on such a block:

```python
if block.content.type == "advisor_result":
    print(block.content.text, block.content.stop_reason)
```